**Q: I've been treating `content_hash` on Compliance API allowlist attestations as server-checked proof of exactly which legal text was accepted. Is that safe to assume?**

That assumption goes too far. On a `desktop_extension_allowlisted` activity, which the Compliance API feed (`GET /v1/compliance/activities`) records when a desktop extension joins an organization's allowlist, the `attestations` array lists legal attestations given with the change. Within each entry, `content_hash` is a digest of the legal text that was accepted, and its purpose is to identify the version of that text.

The value is whatever the actor's client reported. It is not verified against a known document, so read it as the client's statement of which version was accepted.